**Q: Will the campaign-plan skill tell my team which things we actually need to make? We never have time to build everything.**

A: Yes. The brief from the campaign-plan skill in Anthropic's Marketing plugin has a section called Content Pieces Needed, which lists every content asset the campaign requires. Each entry gives the asset's name and type, such as a blog post, email, social post, ad creative, or landing page. It also includes a brief description of what the asset should contain and a suggested timeline for creating it.

The part that bears on a team short of time is the priority. Every asset is marked as either must-have or nice-to-have.